**`message_start` and the message `id`**

`message_start` is the event near the beginning of a streamed model response to the Claude for M365 add-in (Claude for Excel, PowerPoint, Word, and Outlook). It carries the message `id`, the same value recorded as `request_id` on a completed `agent.stream` span at a custom OpenTelemetry collector. Using that match to tie a session to a person works only when the gateway or cloud provider logs record the `id` and identify each user.